**Q: I'm on Claude's Free plan and mostly use it in the browser. My understanding is that I can still get the monthly Reflect recap as long as memory is switched on. Do I have that right?**

Yes, that matches what the Claude changelog announced on July 9, 2026. Reflect, Claude's monthly recap of how you use it, is in beta for Free, Pro, Max, and Ultra plans, so the Free plan is included. The two places named for it are the web and Claude Desktop. The other stated condition is the one you mentioned: memory has to be turned on.